Maria Pia Garcia, Strategic Transformation Director at Mercado Libre, described the company's use of Claude in Anthropic's case study: "I'd almost say we no longer use spreadsheets—everything's automated, and we have dashboards built on Claude all over the place. Now we're redesigning core processes from scratch, AI-first—things people always dreamed of but thought were impossible."